# Four IP doctrines compared across jurisdictions in `/ip-clause-review`

Step 5 of the `/ip-clause-review` skill, part of the ip-legal plugin in Anthropic's claude-for-legal repository, is the jurisdiction note. It exists because IP rules vary by jurisdiction in ways that change the outcome of a clause. The skill instructs Claude to flag an agreement that implicates any of four subjects, and it characterizes each as follows.

| Subject | One treatment | Contrasting treatment |
|---|---|---|
| Moral rights (paternity and integrity) | EU member states, Canada and much of the civil-law world recognize them, and they may not be fully assignable or waivable. | US recognition is narrow, arising under VARA for visual art. |
| Work-for-hire | The US doctrine is statutory (17 U.S.C. § 101) and, for independent contractors, applies only to enumerated categories. | The UK implies assignment in the employment context but not always for contractors. Civil-law jurisdictions handle the matter differently again. |
| Implied license | Common-law jurisdictions may read in a license where the written grant is silent. | Civil-law jurisdictions tend not to do so. |
| Patent indemnity exclusions | Combinations, modifications and user supply of accused features are standard US exclusions. | Their interaction with EU patent law and the UPC is still developing. |

Beyond flagging these subjects, the note has two required statements. It names the jurisdiction whose law governs the agreement, and it reports how the practice profile treats that jurisdiction: standard, escalate or never. The practice profile is the file `~/.claude/plugins/config/claude-for-legal/ip-legal/CLAUDE.md`, which the plugin's cold-start interview writes. The resulting note is a draft that a lawyer reviews and verifies.